**One of my testers switched webcams halfway through a meeting and my Zoom Layers layout looked off afterwards. How can my app find out that the video changed?**

Listen for `onMyMediaChange`. This Zoom Apps SDK event fires when the user's video changes, which covers a camera switch, the "Original ratio" toggle and the "HD" toggle. The event carries the dimensions of the source video in device pixels, under `event.media.video.width` and `event.media.video.height`, so your app can redraw its layout if the new size calls for it. The Layers API reference in the Zoom plugin (anthropics/knowledge-work-plugins) shows the listener like this:

```javascript
zoomSdk.addEventListener('onMyMediaChange', (event) => {
  // event.media.video.width / height — device pixels of source video
  // Redraw your layout if needed
});
```